**Looking up who maintains MCP**

Knowing who currently maintains the Model Context Protocol (MCP) is useful to a contributor outside the `modelcontextprotocol` GitHub organization, since such a person asks a member or maintainer to open a specification pull request for them. The names are kept in the same repository that holds the specification, the docs and Specification Enhancement Proposals, `modelcontextprotocol/modelcontextprotocol`. The file to open there is `MAINTAINERS.md`.